**What Different Roles at Block Do With codename goose**

Block, whose businesses include Square, Cash App and Afterpay, deploys its open source AI agent, codename goose, internally. Claude on the Databricks Data Intelligence Platform is the default model. According to Anthropic's case study, the deployment lets employees across roles link internal tools and systems, analyze complex data, write SQL queries without technical knowledge and automate workflows. Around 4,000 of 10,000 employees were actively using it at the time, spread over 15 job profiles including sales, design, product, customer success and operations.

| Role | Obstacle | What goose does |
|---|---|---|
| Product teams and non-technical staff | No SQL knowledge, and a wait for data scientists | The model writes SQL, sends it to the data endpoint and brings back insights |
| Designers | A high barrier to turning an idea into a working prototype | Builds a functioning version of a page designed in Figma |
| Operations | Work that lives in internal tools | Helps close case tickets through a connected system |

The operations row rests on MCP, which goose uses to connect diverse systems. Block can build an MCP server for any internal tool and plug it into workflows.

The design row reflects an account from Bradley Axen, Block's Principal Data and Machine Learning Engineer. Designers often did not prototype because the barrier was too high, he said, and "Now that barrier is almost entirely gone." A designer can say, "Here's a web page in Figma. Let's make a functioning version." Block's designers now build and test functional prototypes before sharing them.